**File transfers and `connector-downloads` in Claude Code**

File transfers is the option that an owner turns on, on Team and Enterprise plans, for two features added in Claude Code 2.1.354 (December 21, 2026). The first sends local files to connectors that support it, and Claude asks before the first file to each connector. The second saves files that connectors offer, in `connector-downloads` under `~/.claude/projects`. Both features work in the terminal, VS Code and the desktop app. Neither works with `-p`.